**`claude_published_artifact_deleted` and `claude_published_artifact_restored`**

`claude_published_artifact_deleted` is a Compliance API activity type recording that a published artifact was deleted or unpublished. The action may come from the artifact's creator, an organization admin, the Compliance API, or Anthropic, for example when it removes an artifact for a policy violation. One artifact can have more than one of these activities, such as when its deletion is retried. `claude_published_artifact_restored` records Anthropic making available again an artifact that Anthropic had unpublished, and it reverses any `claude_published_artifact_deleted` activity recorded for that artifact.